Owning and improving many specialized subagents at the same time is possible for a team of roughly 23, with only 10 engineers, because of how fast it ships code. That code is produced in Claude Code, mostly with Opus and partly with Fable. The team works at Rocket Money on Rowan, the personal finance agent users reach by text message.